**Q: I already get summary numbers when I benchmark a skill with skill-creator. What does the analyzer agent add on top of those?**

It adds written observations. In benchmark mode, the analyzer agent of the skill-creator plugin reviews all of the benchmark run results and generates freeform notes that help you understand how the skill performed. Its focus is on patterns that would not be visible from aggregate metrics alone. One sample note from the agent's instructions shows the idea: "All 3 without-skill runs for eval 1 produced empty output". Another reads "Skill adds 13s average execution time but improves pass rate by 50%". Both are illustrations of the style rather than measured results.